**We're moving our Claude streaming code in Java over to `client.beta().messages()`. Do we keep the accumulator we already have?**

Swap it. In the Claude Java SDK, an accumulator is the helper that turns streaming events into the final message, with its content, tool calls, stop reason and usage. There are two of them, and the right one depends on the client path that the request goes through:

- For streams from `client.messages()`, use `MessageAccumulator`.
- For streams from `client.beta().messages()`, use `BetaMessageAccumulator`.

Since your calls are moving to the beta path, `BetaMessageAccumulator` replaces `MessageAccumulator` there. Any code that stays on `client.messages()` keeps `MessageAccumulator`. On both paths, let the accumulator assemble the message and don't concatenate the deltas by hand.